Before her team installs anything new, Priya, an engineering manager, writes down what comes inside it. A colleague has proposed a staged project-building plugin for Claude, and she wants its contents on one line of the team wiki.

The plugin is Aqua (AI-powered Quality & Unified Application Engineering), listed in the Claude marketplace. The "What's included" part of its listing names these items:

- `aqua`, the entry point and router
- `aqua-adapt`, for existing code
- `aqua-agents`, which creates subagents
- `aqua-deploy`, for containerization and deployment setup
- `aqua-discover`, which defines the project
- `aqua-feature`, which builds a feature or a change

The listing also includes a `PreToolUse` hook, described as running before a tool call. Priya notes the hook separately, since it is tied to tool calls, whereas the six named items are the router and stages of the workflow.